Two clients invested in the same model can own identical funds, so matching holdings do not show that a saved portfolio belongs to the household under review. Claude therefore asks before using any saved portfolio that carries a different name, and at most lists it as a candidate for the advisor to choose. Names themselves are read loosely, as an advisor would read them, because advisors pick their own labels and exact string comparison is not the test. Both rules are part of `/pre-meeting`, the review prep skill in Anthropic's Claude for Financial Advisors plugin.